**Which plans include Claude profiles and usernames**

Claude profiles and usernames, a feature that lets a person choose a unique @name and show their artifacts on a profile page, is included with two plans: Max and Ultra. Anthropic lists the account type as Individual. The feature is in beta on both plans, as stated in Anthropic's changelog entry of December 15, 2026.